If an organization's announcement never appears in Claude Desktop on 3P, check the log: text that is invalid or too long suppresses the whole message, and the reason is recorded there. The limits are 80 characters on a single plain-text line for the heading and 1,000 characters of Markdown for the content. Only paragraphs, bold, lists and `[words](address)` links with `http` or `https` addresses are supported, and other markup is displayed as plain text or dropped. These two values are the mandatory `title` and `body` attributes of `organizationAnnouncement`, available since version 5.1231.0.